A rollout objective is where a Claude Enterprise rollout should begin, ahead of any settings. A useful one has two halves: what success looks like, and any constraints particular to the company or its teams. The mandate may be broad transformation, or something narrower such as a specific team, a specific workflow, or a commitment leadership has already made. The same five decisions (Structure & Identity, Access, Governance, Spend, Visibility) apply either way, and each is held against the objective.